**Worked example: following one ticket with the RT (Request Tracker) MCP server**

Suppose a user has added the RT (Request Tracker) plugin from the Claude marketplace and asks Claude to find a particular ticket, review what has happened on it, answer it and bring it up to date. The plugin is an MCP server, which provides Claude with named tools, and the request can be mapped onto those tools stage by stage.

**Finding and reading the ticket.** The tools for searching and reading tickets include `search_tickets`, `get_ticket`, `get_ticket_history`, `get_transaction` and `get_ticketsql_grammar`. The search belongs to `search_tickets`, with `get_ticketsql_grammar` as the tool named for TicketSQL, which the plugin uses for ticket searches. The review of the ticket draws on `get_ticket`, `get_ticket_history` and `get_transaction`.

**Checking queues and people.** If the request raises a question about a queue or a person, five tools cover that ground. Three concern queues: `get_queue`, `list_queues` and `get_queue_fields`. Two concern users: `lookup_user` and `get_current_user`.

**Answering and updating.** The tools that create and change tickets are `create_ticket`, `update_ticket`, `add_comment` and `add_reply`. In this example the answer goes through `add_reply` and the change to the ticket goes through `update_ticket`. A request for a comment would use `add_comment` instead, and a request for a new ticket would use `create_ticket`.